Hobbyists spend whole weekends in a genealogy assistant, and its developer trims old turns with a home-made script and times each Claude call by hand. The app ships on several clouds.

Three features address this, and each is in beta on the Claude API, Claude Platform on AWS, Amazon Bedrock, Vertex AI and Microsoft Foundry. Compaction and context editing are the ones to look at for the long conversations. OpenTelemetry SDK spans, which the SDKs emit inside the application, cover the tracing. None of the three is GA on any of those platforms.

Bedrock has a model-specific gap. On-demand, background and keep-tail compaction are not listed there for Claude Fable 5.2 or Claude Mythos 5.2, so a Bedrock build on either model should not count on them and may need to keep the trimming script.